Two cases matter when reading API keys from the Admin API on Claude API version `2026-10-21`. A key tied to a workspace reports that workspace's ID, and the default workspace is no exception. A key scoped to the whole organization reports no workspace ID field at all. The old `workspace_id` field was removed in that version, and the ID, where one exists, now sits in `scope.workspace_id`.